A date range beginning before 2026-07-01 returns null for every managed-auth field in the Claude API's beta Get Connector Usage endpoint (`GET /v1/organizations/analytics/connectors`; Claude Enterprise plan, `read:analytics` scope), even if later days in the range have data. No partial figure is offered. Starting on that date or later lets the endpoint count, exactly, the distinct users with one or more qualifying days, for both `managed_auth_distinct_user_count` (organization-managed credentials) and `individual_auth_distinct_user_count` (users' own credentials). This is the behavior of date-range rollup mode, requested through `starting_date` and `ending_date`.